**Q: Inherited a service that hits Claude Haiku 4.5 through InvokeModel on Bedrock. Does Anthropic document that setup, or is it only on the AWS side?**

Anthropic covers it in the Claude Platform documentation, at:

https://platform.claude.com/docs/en/build-with-claude/claude-on-amazon-bedrock-legacy

That page describes the Amazon Bedrock `bedrock-runtime` integration. `bedrock-runtime` is the endpoint behind the InvokeModel and Converse APIs, so it matches what your service uses. The integration identifies models with Bedrock-style IDs, which differ from Claude API IDs. For Claude Haiku 4.5, expect to see `global.anthropic.claude-haiku-4-5-20251001-v1:0` in the code you inherited. When searching, look for the label "Amazon Bedrock (bedrock-runtime)", since plain "Amazon Bedrock" is listed separately and has its own ID, `anthropic.claude-haiku-4-5`.